**A plugin in a worktree's `.claude/skills/` doesn't load**

When a plugin sits in a worktree's `.claude/skills/` and Claude Code doesn't appear to load it, look at the main checkout's `.claude/skills/` as well. Claude Code may be reading the plugin from there rather than from the worktree. This possibility applies to one situation: a session that you started from the desktop app in a worktree.